**Which part of a long error to believe**

Halima is diagnosing refused heartbeats (status 401 or 403) on her lab's self-hosted Agent Proxy for Claude Code. She ran the diagnostic command as the proxy's account:

```bash
claude self-hosted-agent-proxy doctor
```

The `API:` line failed with `refused to trade the agent proxy key` and a long message that seems to blame several things. She started chasing the first cause it mentioned.

The opening text is only a list of possible causes. The part to act on comes after `deleted or different environment:`, and Halima should choose her fix by the reason written there. For example, when that reason is a revoked key or token or an unrecognized key, she replaces the Agent Proxy key and then restarts the proxy.